A chess coaching app in Java has a tool that hands Claude heavily annotated games. The tool returns them with `ofString()`, and the developer sees nowhere to attach a caching setting to that plain string.

In the Java SDK's tool runner (beta), a `BetaRunnableTool` whose result should use prompt caching builds its `BetaToolResultBlockParam.Content` with `ofBlocks()` instead of `ofString()`. The list holds a text block, and the marker goes on that block through `.cacheControl(...)`:

```java
BetaRunnableTool searchDocuments = BetaRunnableTool.of(SearchDocuments.class, input -> {
    String largeResult = "..."; // the annotated games
    return BetaToolResultBlockParam.Content.ofBlocks(List.of(
        BetaToolResultBlockParam.Content.Block.ofText(
            BetaTextBlockParam.builder()
                .text(largeResult)
                .cacheControl(BetaCacheControlEphemeral.builder().build())
                .build())));
});
```

`SearchDocuments` is the app's class describing the tool's input. The inner block is the place to use because the Java runner does not currently support `cache_control` on the outer `tool_result` block, the wrapper that carries a tool's output back to Claude.